**Commit Commands Plugin: author and version**

The Commit Commands Plugin is a Claude Code plugin that lives at `plugins/commit-commands` in the GitHub repository anthropics/claude-plugins-official. Anthropic is its author, and its README gives the version as 1.0.1. The plugin supplies three slash commands for git work. `/commit` creates a commit with an automatically generated message, `/commit-push-pr` commits, pushes and opens a pull request in one step, and `/clean_gone` removes local branches that have already been deleted from the remote repository.